Rakuten asked non-engineers to use Claude Code as well as its developers, according to Yusuke Kaji, the company's General Manager of AI for Business. In Anthropic's case study on Rakuten, he said: "Thanks to the terminal interface, colleagues from non-technical roles can contribute to coding projects without directly editing code. With appropriate context and coding guidelines, Claude Code acts as a safety guardrail."